**From a claude.ai label to the Claude Tag API field**

An organization owner looking at a Slack channel's page under **Organization settings > Claude Tag** in claude.ai is editing values that code can also reach. **How Claude participates** is `reply_mode`, and **How should Claude work in channels with guests** is `guest_policy`. **Enable Claude Tag in this channel** maps to `enabled`, **Channel instructions** to `instructions`, **Environment** to `environment_id`, and **Model** to `model`. Those identifiers are the six settings of the Claude Tag API, which is in beta for Claude Enterprise organizations only.